**Troubleshooting: a Managed Agents agent points at the wrong custom skill**

*Symptom.* An agent created with `agents.create()` in Claude Platform's Managed Agents was meant to carry your team's invoice-formatting skill, and you suspect that its `skills` entry refers to something else.

*Check the kind of identifier first.* A skill reference has a `type`. With `"anthropic"`, the `skill_id` field holds a skill name such as `"xlsx"` or `"pdf"`. With `"custom"`, it holds the skill ID from the Skills API, a value like `"skill_abc123"`.

*Find the right ID.* Send `GET /v1/skills` (List Skills) to see the skills. Once you have a candidate, `GET /v1/skills/{id}` (Get Skill) retrieves that single skill, so you can confirm it is the one you intended.

*Check the version next.* The `version` field is optional. If your entry omits it, the reference uses `"latest"`. To see which versions the skill has, call List Versions, `GET /v1/skills/{id}/versions`. If the agent should use a particular one, put that specific version number in `version`.

A corrected definition in the Python SDK, where agents sit under the `beta` namespace:

```python
agent = client.beta.agents.create(
    name="Invoice Agent",
    model="claude-opus-5-6",
    system="You prepare invoices.",
    skills=[
        {"type": "anthropic", "skill_id": "xlsx"},
        {"type": "custom", "skill_id": "skill_abc123", "version": "latest"},
    ]
)
```

The `xlsx` entry has no `version`, which is valid because the field is optional on Anthropic skills as well as custom ones.